An agency looks after three Claude API clients: a florist's card-message writer, a driving school's quiz bot and a zoo's exhibit guide. Its report template has a single "estimated savings ($)" column for all of them. That column should change with the evidence behind each client, so that estimates and measurements look different.

The florist shared usage and cost reports, so each savings ceiling (the most a change could cut) is a dollar range labeled `measured`. The driving school has only app-side `usage` logs, which puts it in the same tier as a client that reports just a bill total: ceilings are a percentage of the current bill. The zoo supplied code alone, so its ceilings are relative buckets, "largest / medium / small", or an order-of-magnitude band, with no specific figures.